**Export layout versus real storage paths for the Claude Office add-in**

The folder layout of a Claude Office add-in export is "relabelled for readability, not a path mirror", according to Anthropic's `claude-for-msft-365-install` plugin, and this applies on both platforms. The real locations are nested under salted hashes on macOS and under `…\2\[n]\EBWebView\Default\` on Windows. Because the export's folder names do not match those locations, copying the export back over the real paths will not work.